`plugin_installation_setting` is the `type` of the object that the Claude Enterprise Plugins API returns for an organization-owned plugin's installation setting. It has no `id`; the pair `(plugin_id, target)` addresses it. The remaining fields are `installation_preference`, `created_at` and `updated_at`. The object records no actor, who appears instead on the `plugin_installation_preference_updated` activity event.

```json
{
  "type": "plugin_installation_setting",
  "plugin_id": "plugin_01Hq3vX8kZcN2mB7pR4tY9wL",
  "target": { "type": "rbac_group", "rbac_group_id": "rbac_group_01F3xQqQzXyWvUtSrQpOnMlK" },
  "installation_preference": "available",
  "created_at": "2026-09-02T10:00:00Z",
  "updated_at": "2026-09-02T10:00:00Z"
}
```